**Instead of a consent screen, our staff get blocked outright from the Claude Console on Claude Models on Google Cloud (Anthropic managed). Which Google Admin setting should I check, and where is it?**

Check **Unconfigured third-party apps**, found in the Google Admin console at **Security > Access and data control > API controls > Settings**. Your Google Workspace or Cloud Identity administrator controls it. Google counts the Claude Console of Claude Models on Google Cloud (Anthropic managed) as a third-party app, so any value other than **Allow users to access any third-party apps** can lead Google to block people rather than show them the consent screen. They stay blocked until the administrator allows the app. An administrator who restricts Google services might need to allow it as well.